Giving a `claude-fable-5-2` request a backup model in Python means moving to `client.beta.messages.create` and adding two arguments.

```python
import anthropic

client = anthropic.Anthropic()
response = client.beta.messages.create(
    betas=["server-side-fallback-2026-07-01"],
    model="claude-fable-5-2",
    fallbacks=[{"model": "claude-opus-4-8"}],
    max_tokens=16000,
    messages=[{"role": "user", "content": "Summarize this document"}],
)
```

Should Claude Fable 5.2 decline on policy grounds, the Claude API runs that request again on `claude-opus-4-8` during the same call. This is the beta server-side refusal fallback. It cannot be used with the Batches API or on Amazon Bedrock, Vertex AI or Microsoft Foundry, and Claude Platform on AWS is not listed for it.